**Q: Once I schedule a daily report with Claude Tag, am I stuck with it forever?**

No. Scheduled work in Claude Tag can be listed or cancelled later, and a recurring metrics report is scheduled work. Suppose you created one with this Slack message:

```text
@Claude every morning at 8, post yesterday's key metrics as a chart with a two-line summary of anything unusual.
```

You can afterwards list the scheduled work to see what has been set up, and cancel the report if the team no longer checks those numbers each morning. Claude Tag's documentation calls this kind of scheduled work "standing work" and covers listing and cancelling under "Manage standing work."